When large language models begin writing and improving agent skills on their own, a skills registry does not need a new purpose, in the opinion of one registry's creator. He had always thought of skills as mutable knowledge, so the development fits the design he started with. That creator is Andrew Qu of Vercel, and the registry is skills.sh, which he built on top of Anthropic's open Skills spec. He gave this answer in an interview with Anthropic.